`inferenceBedrockAwsCliPath` is a string key in Claude Desktop's managed configuration that holds the AWS CLI path. It first shipped in v1.13576.0 (2026-06-16). This flat name, one of the `inferenceBedrock` keys, is the MDM (mobile device management) form for plist or registry deployment. In JSON for local-file or bootstrap remote configuration, the value sits two levels below the top, at `inference.awsEnv.awsCliPath`.

```json
{
  "inference": {
    "awsEnv": {
      "awsCliPath": "<string>"
    }
  }
}
```